More and more members of a motoring club drive electric cars, and the club's insurance arm wants a chat assistant for them. Its developer is unsure how the first few turns should go before pricing ever comes up.

A worked pattern appears in Anthropic's customer support agent guide, whose example is a car insurance chat with Claude. The early turns run in this order:

1. The customer opens the support chat, and Claude greets them warmly and initiates the conversation.
2. The customer asks about insuring a new electric car, and Claude provides relevant information about electric vehicle coverage.
3. The customer asks about needs unique to electric vehicle insurance, and Claude gives accurate, informative answers along with links to the sources.

The developer can adopt these turns as the opening of the club's own ideal interaction, including the expectation that detailed answers carry source links.